No design work should begin until each tool named in `TOOLS.md`, the file describing how tools are called, has responded on the machine. To find out, the user starts Claude Code in a working folder outside the repository, containing `TOOLS.md`, `target/` and `controls/`, and pastes a prompt. It asks Claude to report missing files, run `nvidia-smi`, run the smoke tests singly and show a table marking tools OK or failed. A first attempt needs 10 to 20 minutes, largely for fixing `TOOLS.md`. This is step 2 of Route A, the GPU-machine route in Anthropic's Binder Gauntlet guide.